# Build checklist: dependencies for client-side MCP helpers in six SDK stacks

Use this list when preparing build images for services that run their own Model Context Protocol (MCP) client next to the Anthropic SDK. The client-side MCP helpers convert MCP types to Claude API types, and each language packages them differently.

1. **Python.** Confirm Python 3.10 or later, which the `mcp` extra requires, then install the extra:
   ```bash
   pip install "anthropic[mcp]"
   ```
2. **TypeScript.** Install the Anthropic SDK and the MCP SDK together:
   ```bash
   npm install @anthropic-ai/sdk @modelcontextprotocol/sdk
   ```
3. **C#.** Add two packages. `Anthropic.Mcp` holds the helpers, and the official `ModelContextProtocol` package supplies the MCP client:
   ```bash
   dotnet add package Anthropic.Mcp
   dotnet add package ModelContextProtocol
   ```
4. **Go.** Fetch the `mcp` subpackage of the Anthropic Go SDK, which is built on the MCP Go SDK:
   ```bash
   go get github.com/anthropics/anthropic-sdk-go/v2/mcp
   ```
5. **Java.** Check for Java 17 or later. The base SDK supports Java 8, but the separate helper artifact does not. Declare both dependencies, shown here for Gradle:
   ```kotlin
   implementation("com.anthropic:anthropic-java:3.27.0")
   implementation("com.anthropic:anthropic-java-mcp:3.27.0")
   ```
6. **PHP and Ruby.** PHP's helpers use the official MCP PHP SDK, and Ruby's use the official `mcp` gem:
   ```bash
   composer require "anthropic-ai/sdk" "guzzlehttp/guzzle:^7" "mcp/sdk"
   bundle add anthropic mcp
   ```

The two runtime versions to verify in an image are Python 3.10 and Java 17.